**Inspecting, changing or ending a service account's workspace membership**

Taking a service account out of a workspace is a DELETE on `/v1/organizations/workspaces/{workspace_id}/service_accounts/{service_account_id}`, answered by a `ServiceAccountRemoveResponse`. The same path accepts GET to inspect the membership and POST to change it, and those two are answered by a `BetaServiceAccountWorkspaceMember`. In the Anthropic TypeScript SDK the leading argument for all of them is the service account ID. They are the beta methods `remove`, `retrieve` and `update` of `client.beta.organization.workspaces.serviceAccounts`.

```ts
// ServiceAccountRemoveResponse
client.beta.organization.workspaces.serviceAccounts.remove(serviceAccountID, { ...params })
// BetaServiceAccountWorkspaceMember
client.beta.organization.workspaces.serviceAccounts.retrieve(serviceAccountID, { ...params })
client.beta.organization.workspaces.serviceAccounts.update(serviceAccountID, { ...params })
```